**The PostToolUseFailure event in Claude Code**

Claude Code hooks are user-defined handlers, such as shell commands or HTTP endpoints, that run automatically at set points in a session. One of those points is `PostToolUseFailure`. It runs when a tool began executing and then failed, which happens in two ways: the tool threw an error, or an MCP tool sent back an error result. Typical jobs for a handler on this event are recording failures, raising alerts, and giving Claude corrective feedback.

To narrow the event to certain tools, use a matcher. `PostToolUseFailure` matches on tool name and accepts the same values as `PreToolUse`, the event tied to the moment before a tool call runs.

The boundary of the event is whether execution started. A call that is turned away beforehand never reaches it. Three kinds of rejection fall in that group:

- The tool name is unknown.
- The input fails schema validation or the tool's own validation.
- Permission is denied.

These rejections differ in which hooks see them. A validation rejection is returned as a `tool_use_error` result before any hook runs, so it fires neither `PreToolUse` nor `PostToolUseFailure`. A permission denial does fire `PreToolUse`, but it still does not fire `PostToolUseFailure`.

A failure count built on this event therefore measures tools that ran and went wrong, such as an `npm test` command in the Bash tool that exited with code 1. It leaves out malformed calls and denied calls.